**We're deciding between the Anthropic SDK and our in-house HTTP wrapper for a Compliance API integration. Does the choice affect how 500 errors get retried?**

Yes, in one specific way. The Compliance API marks a deterministic 500 with the response header `x-should-retry: false`, which tells the client that a retry will fail identically. The Anthropic SDK honors that header automatically, so you write nothing extra.

A generic retry library that resends on every 5xx will keep repeating a request that cannot succeed. If your wrapper works that way, add a check that suppresses the retry. In Python, given the status code and response headers:

```python
def is_deterministic_500(status, headers):
    return status == 500 and headers.get("x-should-retry") == "false"
```

Skip the retry whenever this returns `True`.